An ecology graduate student has heard that robust regression treats outliers differently from an ordinary linear fit. She already has a scatter of hand-placed points on an interactive canvas that Claude built in her Claude.ai chat. Her plan was to request a separate chart, recreate the points there and compare the two by eye.

Rebuilding is unnecessary, because Claude can overlay a second thing on the canvas that she already made. She sends a follow-up in the same conversation:

```
Overlay a robust regression on the same points I made. I want to drag the outlier and watch both lines move.
```

Both lines stay visible on her own points. As she drags the outlier, she sees how the two fits respond differently to the same movement.